xlsxwriter is a Python package that Claude can use when creating spreadsheet files. Certain advanced features require Claude to work with software packages, which act like specialized tool kits. For spreadsheets, mentioning "xlsxwriter" in the prompt enables sparklines (small inline trend charts), advanced conditional formatting and sophisticated chart styling. A prompt can put it this way: "You may need to write a Python script using xlsxwriter to get the sparklines and advanced features working."